**Worked example: a W-9 with cryptic field names**

The `/pdf-viewer:fill-form` command in Anthropic's PDF Viewer plugin illustrates its method with a sample exchange that begins, "Help me fill out this W-9".

In the example, Claude opens the form with `display_pdf`, and the returned `formFields` list holds these names:

```
f1_1, f1_2, f1_3, c1_1, ...
```

None of them says what the field is for. The command file describes this as common: many real-world PDFs use machine names such as `Text1` or `Field_7`, or leave fields nameless, and the readable label ("SSN", "Date of Birth") is printed on the rendered page beside the field instead of being stored in its metadata.

The prescribed remedy is to call `interact` with `get_screenshot` on each page that has fields and read the labels next to the bounding boxes. The screenshot of page 1 shows `f1_1` next to "Name", `f1_2` as "Business name", and `c1_1` as the "Individual" checkbox. The fields can then be filled by name.

Values come from one of two places under the command's rules: conversation context (a name, date or email) or a question to the user that describes the field by its visual label. The example uses both: "I'll fill Name and Date from what I know — what's your TIN and business address?"

After the answers, Claude runs `fill_form` and `get_screenshot` and presents the result, adding, "The signature line is still blank — want to add your signature with `/pdf-viewer:sign`?" This follows the command's note that signature fields are usually separate, so text is filled first and the signature image is left to `/pdf-viewer:sign`.